A developer building a market-research agent on the Claude API notices two kinds of bulk in long sessions: Claude's thinking from earlier turns and pages of old search results. She assumes she has to pick one to trim.

She can trim both. Context editing, a beta feature enabled with the `context-management-2025-06-27` header, selectively clears content from conversation history on the server before the prompt reaches Claude. Its two strategies, thinking block clearing (`clear_thinking_20251015`) and tool result clearing (`clear_tool_uses_20250919`), work together in a single request. One ordering rule applies: with multiple strategies, `clear_thinking_20251015` must come first in the `context_management.edits` array.

In Python, she passes this value as `context_management` to `client.beta.messages.create(...)`:

```python
context_management = {
    "edits": [
        {"type": "clear_thinking_20251015", "keep": {"type": "thinking_turns", "value": 2}},
        {"type": "clear_tool_uses_20250919"},
    ]
}
```

Listing the tool result strategy ahead of the thinking strategy would break that rule.